**Extending a connect token that is about to run out (Claude Enterprise MCP tunnels)**

*Ours was issued for 180 days and we're nearly there. I assumed it would refresh in the background. Is there an "extend" step?*

Renewal works by replacement. An Owner creates a new connect token in claude.ai, and you swap it for the old one in your deployment. The Owner chooses among three lifetimes: 90, 180, or 365 days. Do the swap before the current token expires. The connect token is the credential that lets a tunnel client (a pod or host running the tunnel stack) connect to the MCP tunnel and receive its requests, and requests fail once it has expired. Since the work is split between an Owner and whoever operates the deployment, agree on a date with them.